A vault in Claude Managed Agents (beta, header `anthropic-beta: managed-agents-2026-04-01`) holds the credentials for an MCP server URL, so the agent definition carries none. The agent, created with `POST /v1/agents`, describes the server by `type`, `name` and `url` only:

```json
"mcp_servers": [
  { "type": "url", "name": "my-tools", "url": "https://my-mcp-server.example.com/sse" }
]
```

The vault enters later, when `POST /v1/sessions` lists its ID:

```json
"vault_ids": ["vlt_abc123"]
```

Auth does not belong in the `mcp_servers` entry. The agent request carries configuration, and the session request attaches the vault with the secrets.